**`up_to_message_id` in `fork_session()`**

`up_to_message_id` is an argument of `fork_session()` in the Python Claude Agent SDK (`claude-agent-sdk` v0.1.51 or newer). It sets where the copied transcript ends: the fork contains the source session up to and including the message with that UUID, instead of the full history. The UUID is the `uuid` field of a message returned by `get_session_messages()`.

```python
from claude_agent_sdk import fork_session, get_session_messages

msgs = get_session_messages(source, directory=DEMO_DIR)
fork = fork_session(
    source,
    directory=DEMO_DIR,
    up_to_message_id=msgs[1].uuid,
)
```

In this example, `source` is a session ID, `DEMO_DIR` is its project directory, and the fork ends at the second message.